An IT lead at a logistics firm, Devon, has been asked to approve a plugin his team wants in Claude for tunnelling and traffic work. Before signing off, he needs an inventory of everything it contains.

The plugin is Ngrok Agent Skills, from the Claude marketplace, and it includes six skills. expose-localhost puts a local service on the public internet. ngrok-engine is a reference for ngrok's traffic model. ngrok-setup handles authentication and getting ready to use ngrok. ngrok-surfaces explains how to apply an endpoint and Traffic Policy on the surface the user is working in. provision-sandbox-access gives each sandbox, container, device or tenant its own isolated endpoint. receive-webhooks verifies inbound webhooks and delivers them to a local or private service. Devon can write those six names into his approval note.